Prompting a person only for actions that can press keys takes two checks in the Anthropic Python SDK's computer toolset (`computer_toolset_20260801`, beta): whether the tool is `type`, `key` or `hold_key`, and whether its input has a `text` value. If neither holds, the call is approved with `True`. Otherwise your own `ask_user` function decides. The values come from `context.member` and `context.input` on a `BetaComputerConfirmContext`, the single parameter of the `confirm` callback.

```py
import json
from anthropic.tools.computer import BetaComputerConfirmContext

def confirm(context: BetaComputerConfirmContext) -> bool:
    # the `text` of a click, scroll or drag can press any key
    if context.member not in {"type", "key", "hold_key"} and not getattr(context.input, "text", None):
        return True
    # json.dumps escapes every non-ASCII and control character
    return ask_user(f"Allow {context.member}?\n{json.dumps(context.input.to_dict(), indent=2)}")
```